The claude-tag-oncall plugin for @Claude Tag in Slack has Claude keep exactly one reaction on an alert in every investigation, asked for or not. It is 👀 from the moment Claude starts looking. When the work is done, 👀 is removed and swapped for 🏁 `checkered_flag`, or for 🔁 `repeat` on a flapping close, or for the verdict a person still has to act on. The swap covers every relay of the alert deduped into the same thread, not just the first.